Recurring website monitors need to be created, inspected, changed, run, paused and stopped, and eight tools match those steps. `create_monitor` and `update_monitor` set up and modify a monitor, `get_monitor` and `list_monitors` retrieve them, and `run_monitor`, `pause_monitor`, `resume_monitor` and `cancel_monitor` control whether one runs. This set of monitoring tools comes with the TinyFish plugin for Claude.